A payroll software vendor retires username-and-password logins in favor of tokens. The developer at an accounting firm tries to edit the stored login in place so that Claude keeps working.

That edit isn't possible in the Claude Tag API (beta, Claude Enterprise only). A Bundle credential's `auth` object holds its secret and settings, and any update that sends `auth` has to include the credential's `type`. That value is fixed once the credential exists, so a `basic` credential can't become a `bearer` one.

Moving to another type takes two requests under `https://api.anthropic.com/v1/organizations/claude_tag/bundles/{bundle_id}`. First, `DELETE /credentials/{credential_id}` removes the old credential. Then `POST /credentials` adds the new one with `auth.type` set to `bearer`. Deleting first matters when hosts and path prefixes stay identical, because an exact duplicate returns `409`.